An in-store kiosk answers shoppers' questions about electronics. Its developer put "never look things up more than five times" in the system prompt and wonders whether that sentence guarantees anything.

With the Claude web search tool, the system prompt steers and `max_uses` enforces. Prompt wording can encourage Claude to search more readily or to prefer answering directly. A firm limit comes from the `max_uses` parameter, which caps how many searches happen in a turn.

In the Messages API, the parameter goes on the tool definition. With the Python SDK:

```python
client = anthropic.Anthropic()

response = client.messages.create(
    model="claude-opus-5-6",
    max_tokens=4096,
    messages=[{"role": "user", "content": "Which new headphones were announced this month?"}],
    tools=[{"type": "web_search_20250305", "name": "web_search", "max_uses": 5}],
)
```

Claude Managed Agents includes web search by default but without `max_uses`.